**Q: No payroll connector here, and I type everything into my provider by hand. Am I right that the payroll-prep skill in Anthropic's Small Business plugin still gives me something usable?**

Yes. When no payroll connector is present, the payroll-prep skill produces a manual-entry sheet. It holds the same payroll data as the run sheet, laid out in the order the owner's payroll provider asks for it. The skill describes the goal as making keying it in "transcription rather than translation": the owner copies values in the provider's own sequence without rearranging them. The manual-entry sheet is one of three output formats, alongside the chat summary and the XLSX run sheet.